**Gray messages and IDE selections in the Claude Code queue**

Queued messages in Claude Code, meaning those you submit with `Enter` while Claude is working, appear in gray, and so do sent messages, until Claude starts responding to them. The color lets you tell which messages Claude hasn't started on yet. A queued message can also carry a selection attached from a connected IDE. In that case it keeps the selection you had at the moment you pressed `Enter`.